Imagine a self-hosted Claude Managed Agents session on a sandbox image that you built yourself, where the expected repository is absent and no error was recorded. A clone that was attempted and failed would have left a `session.error` event naming the cause. With no such event, check the image's startup order: the session's repositories are cloned by a script that has to run ahead of the worker (the process that executes tools). That script is `cma-with-repositories`.